CMEK monitoring on Claude Platform, meaning alerts on customer-managed encryption keys, needs more than the `external_key.failed` and `external_key.recovered` events of organization webhooks (beta). Add alerts on three Messages API errors: `cmek_key_disabled`, `cmek_key_network_blocked` and `cmek_key_unreachable`. Also catch up on missed events at a regular interval. One gap to plan for: when keys at several organizations start to fail at about the same time, you might miss both events and the emails, because the cause might be Anthropic or a cloud provider.